**Customizing the list of models shown by `/model`**

Someone who wants Claude Code's `/model` picker to show their own models, in their own order and under their own labels, can add entries after the built-in choices or swap the built-in choices out entirely. Bedrock ids, Vertex ids and other id spellings all work. Claude Code 2.1.243 (August 25, 2026) introduced this control as the `modelPicker` setting.